**I'd like to try talking to Claude in Claude Duet for Mac. Closing the window hangs up, right?**

No. Start a voice call by choosing "Talk with Claude" or pressing Control-Command-T, and it keeps listening after you minimize or close the window or hide the app. It also listens while you use other apps, for up to an hour. The call ends sooner if nobody speaks, and locking your Mac or putting it to sleep ends it.

What's said on the call, including by people nearby, can be saved in the chat. Let them know before you start.